**After the first Argo CD sync succeeds, is there follow-up work?**

*Hello! First time deploying a Claude Enterprise MCP tunnel stack. The initial sync went through. One teammate says I'm done, and another says I must flip a setting. Who's right?*

Either one could be right, because the answer depends on who creates your certificates.

If you used a setup token, you're done. Once the setup component has completed one successful run, it makes no API call, so later syncs work without the token.

If the certificates come from your own CA (certificate authority), one task remains: set `setup.skip: true` in your chart values and sync again. That value stops the setup component from running on later full syncs, where it would otherwise run each time.